OAuth token and secret rotation is one step in investigating a compromised MCP tunnel in Claude Enterprise. Its scope is every server that the tunnel routes to, and any authorization server among them counts. For each such server, rotate the OAuth tokens and the secrets that it issued. The step comes after you contact your Anthropic account team and before you review the logs.